Gwen, an operations director, has been asked to write a one-page policy on the reusable workflows and toolkits employees build in Claude Enterprise. Her draft is a jumble of toggles with no structure.

Governing customizations in Claude Enterprise comes down to three questions, and they make a workable outline. First, what are customizations allowed to do when they run? For skills, which are packaged workflows, that depends on capabilities such as running code, searching the web, or reading files. Second, who can create them, and who can use them? That involves the organization-wide skills setting plus custom role capabilities. Third, how do they move from the member who built them to everyone else? Distribution controls govern that spread. Gwen can give each question a heading and file every setting under one of them.